On Monday, an editor at a regional news site gave Claude access to `acme/elections` by hand in claude.ai. By Tuesday the access was gone. Overnight, a deploy script had pushed the team's saved repository list.

The script calls Update Bundle Repositories in the Claude Tag API (beta, limited to Claude Enterprise organizations). A Bundle grants Claude access in the Slack channels or workspaces it is attached to, through a write access list and a read-only list. The update accepts either list or both, and anything missing from a list that is sent gets removed, even an entry added in claude.ai. The script should call Get Bundle Repositories first, merge the entries to keep into its own copy, and then send the result:

```json
{"repositories": ["acme/cms", "acme/elections"]}
```